**Do I need to write my own webhook signature check?**

*For other services I've always hand-rolled signature and timestamp checks, then deserialized the payload myself. I figured Claude Managed Agents webhooks in Rust would need the same. Is there a reference implementation to copy?*

You don't have to write one, because the Rust SDK does all three jobs in a single beta call:

```rust
let event = client.beta().webhooks().verify(&body, &headers)?;
```

`verify` checks the delivery's signature, checks its timestamp, and returns the parsed event, so a separate deserialization step isn't needed. The one requirement on your side concerns `body`: pass the raw request body, as it arrived, along with the request's headers. Set up the handler so that it receives the unparsed body. The signing secret comes from `ANTHROPIC_WEBHOOK_SIGNING_KEY`, which `Client::from_env()` reads.